A drone-mapping company records what its agent says in a build log. A reviewer looking at the new code notices that it sends the task first and only afterwards begins listening for the agent's output, and asks whether the order matters.

It does. A Claude Managed Agents session has an event stream, and that stream delivers only events that occur after it opens. Anything that happens between the send and the moment the stream opens would not arrive on it. The rule is stream first, send second, as in this TypeScript SDK code:

```typescript
const stream = await client.beta.sessions.events.stream(session.id);
await client.beta.sessions.events.send(session.id, {
  events: [{ type: "user.message", content: [{ type: "text", text: "Review the tiling module" }] }],
});
```

The stream is then read with `for await`. A stream can also fail or end before the turn is over, so the client reconnects until it reads the status that ends the turn.